A plugin owned by an organization member has version archives that hold the member's own files. Downloading one of those archives is an event in the compliance activity feed, the paginated list that the Claude API returns for the authenticated tenant from `GET /v1/compliance/activities`. To find such downloads, the value to pass in the `activity_types[]` filter is `claude_plugin_archive_accessed`.